How soon does a self-hosted Claude Managed Agents (beta) worker lose the use of a credential that you have revoked? It loses it on its very next call, since each request is checked for revocation. This matters when you suspect a leak and revoke and replace the credential right away. The behavior applies to the environment service key, `ANTHROPIC_ENVIRONMENT_KEY`, which authorizes work queue polling and result submission.